**Q: What assumptions does the Claude model × effort staircase walk make? I want to know how it fails before I trust it.**

The walk, which traces a quality-floor boundary through a grid of model tiers and effort notches, rests on two regularities. First, within one tier, cost rises with effort. That held in every measured row, although cost bands across different tiers can overlap. Second, at fixed effort, quality rises with tier, which held in every measured pair. Where that second relationship bends, the walk mis-prunes and discards cells incorrectly. Catching this is part of the purpose of a registered confirm run, a verification you commit to in advance. State the tier assumption explicitly in your search plan.